To message Claude privately in Slack after connecting a Claude account, a member needs either a seat that includes Claude Code or, on the Enterprise plan, Cowork access on a **Standard** seat or a usage-based **Chat** seat. The conversation then runs on that member's account and is billed to their seat, unlike channel work, which bills to the organization. This is how Claude Tag, available on Team and Enterprise plans, handles one-to-one DMs from connected members.